# Review thread: where should these Claude API calls live?

**Pull request:** a support service that uses a Claude agent. The service launches the Anthropic CLI (`ant`) as a subprocess to create a session for each ticket, and it creates its agent through the SDK at every start-up.

**Reviewer:** The two halves are swapped. Sessions and events are the data plane: dynamic resources touched on every task and every turn. They belong in application code through the SDK. Call `sessions.create()` once per ticket, read with `events.stream()`, react to tool calls and send with `events.send()`.

**Author:** The subprocess works, though. Is there something `ant` cannot do here?

**Reviewer:** No. The CLI and the SDK hit the same API, and the guideline of CLI for the control plane and SDK for the data plane concerns where a call lives. These calls are driven by the product, so they fit in its code.

**Author:** And the agent?

**Reviewer:** That is control plane, along with environments, skills, vaults and files. An agent is relatively static, so handle it once per deploy or ad hoc with `ant apply`, and use `list`, `retrieve`, `archive` and `--debug` when inspecting or cleaning up.

**Author:** Will the SDK find the credentials that `ant` found?

**Reviewer:** Current Anthropic SDKs resolve credentials in the same order, minus `ant`'s platform steps. Check your version as well. Python before 2.0, TypeScript before 1.0 and PHP before 1.0 try the active profile earlier than Workload Identity Federation, and those TypeScript versions do the same with a `default` profile. This service pins a Python SDK older than 2.0, so an active profile on the host would be tried before the federation variables.